**Two paths in our logs look almost identical: `/v1/messages` and `/v1/messages/count_tokens`. What's the difference?**

They belong to two different parts of the Claude API.

```
POST /v1/messages
POST /v1/messages/count_tokens
```

The first is the Messages API. It sends messages to Claude for conversational interactions, so this is the call your application makes when it talks to the model.

The second is the Token Counting API. It counts the tokens in a message before you send it, which helps you manage costs and rate limits. If your logs show the counting path just ahead of the plain one, the likely explanation is that your code measures a message first and then sends it to Claude.